A marketing agency opens a Slack channel for each client and closes it when the contract ends. Its operations developer wants a timeline of when Claude was set up in each channel, reconfigured and removed, without asking account managers to report it.

The Activity Feed records four Claude Tag events for this lifecycle while the Compliance API is on. In their names, an agent is a Slack channel or Slack workspace.

* `ccr_agent_created`: a channel or workspace is set up.
* `ccr_agent_slack_binding_created`: a channel or workspace is set up and tied to its Slack IDs.
* `ccr_agent_updated`: a setting changes on a channel or workspace.
* `ccr_agent_deleted`: a channel or workspace is removed.

The timeline opens with the two setup events, adds a row for each `ccr_agent_updated`, and closes at `ccr_agent_deleted`. The Claude Tag API is in beta and available to Claude Enterprise organizations only.